**Briefing for accountants: the Summ connector**

*The service.* Summ's listing on the Claude marketplace says that Summ produces accountant-ready crypto tax reports from transaction history held on exchanges, in wallets and on blockchains. The connector on that listing attaches an AI assistant to a Summ account.

*Relevance to accountants.* The listing's first stated audience is people whose portfolios are messy: years of history, multiple exchanges, and DeFi (decentralized finance) activity across several chains. It adds that the connector is "equally useful for accountants reconciling a client's data before lodgement," lodgement being the submission of the tax filing.

*Reports and settings.* Three kinds of report can be checked through the assistant, for any tax year: capital gains, income and inventory. The assistant can also be asked to review the tax settings and show how they affect a calculation.

*A check before trusting figures.* The connector lets a user confirm that an import has finished syncing before relying on the numbers.

*Related tools.* For reports, tax and portfolio data, the listing names `get_tax_report`, `export_report`, `get_tax_settings`, `get_portfolio`, `get_data_issues`, `get_amma_statement_status`, `get_dividend_reinvestment` and `get_pending_corporate_actions`. Two further tools, `get_plans` and `get_summ_skill`, are listed as well.